**Reading or changing a single environment from Go**

When a Go program already holds an environment ID, it can read or change that environment at the Claude API path /v1/environments/{environment_id}. Reading is a GET request with `anthropic.BetaEnvironmentGetParams`, and changing is a POST request with `anthropic.BetaEnvironmentUpdateParams`. Either way the result is an `*anthropic.BetaEnvironment`. In the Anthropic Go SDK's beta namespace, the read is `client.Beta.Environments.Get` and the change is `client.Beta.Environments.Update`.

```go
// query is an anthropic.BetaEnvironmentGetParams
env, err := client.Beta.Environments.Get(ctx, environmentID, query)

// params is an anthropic.BetaEnvironmentUpdateParams
env, err = client.Beta.Environments.Update(ctx, environmentID, params)
```